The IT manager of a game studio runs several Anthropic organizations, one for each title, all linked to a single Verification Portal profile (portal.anthropic.com). She plans to enroll the organization behind an internal quest-writing tool in a beta safeguards program on Claude Platform on AWS, and expects the others to stay untouched.

Accepting the Enterprise Frontier Safeguards (EFS) terms reaches further than that. It turns on the Compliance API, which starts recording activity, for her organization and for any other eligible organization linked to her Verification Portal profile. An organization linked to the profile after she accepts can get the Compliance API too.

Before she clicks **Accept terms**, she should look at which organizations are linked to the profile, and keep the same effect in mind when linking another one later.